**Q: Quick sanity check: for a plain one-block text answer streamed from the Claude API over raw HTTP, does `message_delta` come before or after the block closes?**

After. In the raw Server-Sent Events (SSE) stream, a reply with a single text block runs in this order:

```
message_start
content_block_start
content_block_delta
content_block_stop
message_delta
message_stop
```

The outer pair frames everything: `message_start` fires once at the beginning and `message_stop` once at the end. Inside that frame, `content_block_start` opens the block, `content_block_delta` fires for each token or chunk, and `content_block_stop` closes it. Then `message_delta` follows with message-level updates, namely `stop_reason` and usage, and `message_stop` finishes the stream.